Guest-message replies at a hotel group began to be refused one morning, although nobody had disconnected anything. The logs of the messaging product show a server error just after the group's billing manager approved a broader set of permissions.

The product charges its Claude API requests to the hotel group through Linked billing, a beta Claude Platform feature built on a connection between the customer's Claude organization and a user profile. A code exchange for a change of scopes ends the earlier connection and makes a new one. If that exchange fails with a 5xx response, the earlier connection might have ended already, and requests billed to the customer are refused until a new exchange succeeds.

Recovery has two steps:

1. Send the customer to approve again with the new scopes.
2. If that exchange returns `invalid_grant`, unlink the customer and have them link again.